**Q: While debugging I want to loosen a permission policy on my own session, but my teammate is worried because production uses the same agent. Is she right to be?**

The shared agent is not affected. In Claude Managed Agents (beta), updates to a session's `agent.tools` or `agent.mcp_servers` are session-local: they don't apply to the underlying agent, and they don't require a new agent version. That covers permission policies and per-tool web settings such as domain filters.

The reverse also matters: a fix you make on the session doesn't reach the agent either. Make the update while the session is `idle` with no open workflow run, and send the complete array, because the array you provide replaces the existing one.